A backend engineer named Tomasz runs a small relay service that forwards Claude's output to browsers piece by piece. The service never looks at the finished reply, and many connections share a container with tight memory limits. He'd like the leanest way to receive output as it is produced.

In the Anthropic Python SDK, `client.messages.create(..., stream=True)` fits this case. It is an alternative to the `client.messages.stream()` helper and returns an iterable of the events in the stream. It uses less memory, most notably because it doesn't accumulate a final message object.

```python
events = client.messages.create(
    max_tokens=1024,
    messages=[{"role": "user", "content": "Say hello there!"}],
    model="claude-sonnet-5-6",
    stream=True,
)
for event in events:
    print(event.type)
```

Should Tomasz later need the assembled message, `client.messages.stream()` is the option that accumulates it for him.